**Topaz upscale pricing on QuickDesign?**

QuickDesign charges for `topaz-video-upscale` by the second, at a rate set by resolution. The QuickDesign skill lists three rates: 720p costs 1 credit per second, 1080p costs 2 credits per second, and 4K costs 8 credits per second. A second of 4K therefore costs four times as much as a second of 1080p. Adding the `--fps60` flag for 60fps doubles whichever rate applies. To check a 24-second 4K job against the live price, run:

```bash
quickdesign cost topaz-video-upscale -d 24 -r 4k
```